By default, Claude Sonnet 5.5 has adaptive thinking switched on, so it chooses for itself how much to think. A developer who wants the model to skip up-front thinking cannot use the thinking type `"disabled"`, because Claude Sonnet 5.5 rejects that value with a 400 error. What works is keeping effort at `high` or lower and sending the lowest thinking setting, which is named `between_tools`:

```
thinking: {type: "between_tools"}
```